**We turned on Claude Approvals and its check shows up on our pull requests. Does that mean nothing merges until it passes?**

Not by itself. Claude Approvals adds a check to the GitHub pull requests that it evaluates, and that check reports who has to approve each one. It works this out from a policy, which is a file in your repository.

Reporting is different from blocking. The check stops a merge only where you make it a required check in GitHub, and your repository's branch rules are what decide whether a pull request merges. If you want the policy to act as a gate, mark the **Claude Approvals** check as required in GitHub and enforce the policy. While the check is optional, a pull request can merge without human review.